# How to erase one project's local state with `claude purge`

The `claude purge` command removes what Claude Code has stored about a single project. On versions before v2.1.288, the command was `claude project purge`. In the steps below, `~/work/my-repo` stands for the path to your own project.

**1. Know what will go.** A purge deletes the project's transcripts and auto memory under `~/.claude/projects/`, its per-session entries in `tasks/`, `debug/`, and `file-history/`, the prompt lines in `history.jsonl` that match the project, and the project's entry in `~/.claude.json`, which covers trust, history, and MCP servers.

**2. Preview the plan.** A dry run lists every matching item with the reason it is included, and deletes nothing:

```bash
claude purge ~/work/my-repo --dry-run
```

**3. Run the purge.**

```bash
claude purge ~/work/my-repo
```

Claude Code prints the full plan and then asks once, for example:

```text
Delete 3 item(s) for /home/user/work/my-repo from this computer? This can't be undone. [y/N]
```

Nothing is deleted unless you answer `y`.

**4. Adjust the command when needed.** Leave out the path to choose the project from an interactive list. Add `-i` to go through the plan one item at a time. In a script, add `--yes` to skip the confirmation prompt:

```bash
claude purge ~/work/my-repo --yes
```

When Claude Code holds no state for the path you gave, the command prints an error and exits with status 1.